**Does every Anthropic SDK accept a replacement HTTP client?**

*I'm writing an internal guide and was going to state that you can swap the HTTP client at construction in any language. Correct?*

Add an exception for Ruby. The Anthropic Ruby SDK is left out of the rule that you can replace the HTTP client when you create the client. What its constructor, `Anthropic::Client.new`, takes instead is a `proxy` option. Other SDKs do accept a replacement at creation time, each under its own name, such as `http_client` in Python, `fetch` in TypeScript, `HttpClient` in C# and `option.WithHTTPClient()` in Go. Your guide should point Ruby developers to `proxy`.